An identity token reaches the MCP tunnels setup component on Claude Platform (research preview) by exactly one route: `ANTHROPIC_IDENTITY_TOKEN` or `ANTHROPIC_IDENTITY_TOKEN_FILE`. Alongside it go a federation rule ID in `ANTHROPIC_FEDERATION_RULE_ID` and an organization ID in `ANTHROPIC_ORGANIZATION_ID`, while a workspace ID in `ANTHROPIC_WORKSPACE_ID` may be left out. Together these environment variables let `setup init` authenticate through Workload Identity Federation when it registers the CA and retrieves the tunnel token.